# How to remove a channel or a credential with the Claude Tag API

These steps apply to the Claude Tag API beta, which only Claude Enterprise organizations can use. Requests carry `anthropic-beta: experimental-claude-tag-2026-10-21`.

## Remove a Slack channel

1. Set `enabled` to false on the channel, which turns Claude off there.
2. Remove the channel.

Skipping the first step while Claude is on produces a `400` with the code `slack_channel_enabled`:

```text
id: Claude is on in this channel; set `enabled` to false on the channel and then remove it
```

The setting that turns Claude on can be the channel's own or an inherited one, so a channel where you never enabled Claude directly can still be refused.

## If your organization has a restricted compliance configuration

Under a restricted compliance configuration, zero data retention being one example, the API answers every `POST` with `403` and the code `compliance_configuration_restricted`, including a `POST` that does nothing but clear a value. `DELETE` requests are still accepted, and these organizations have an allowance that others lack: they can remove a channel while Claude is on in it. Go straight to the removal.

The same code can also come from a customer-managed encryption key, under which the API can refuse some requests. For either cause, your Anthropic account team can tell you what your organization is able to change.

## Remove a Bundle credential

Credentials belong to a Claude Tag Bundle, alongside its repositories, plugins and domain entries. If deleting one returns `403` with `claude_tag_credentials_not_enabled`, the credential endpoints aren't available to your organization. Have an organization owner delete the credential in claude.ai.